A trial customer of a genealogy research assistant wants to connect with a $200 monthly limit, but the approval page won't accept that amount. The developer is puzzled: the company pays Anthropic by invoice, buys no prepaid credits, and expected looser rules.

The app is an unpublished Linked billing app, part of the Claude Platform OAuth beta, and invoiced billing grants no exemption during testing. Only people on the app's **Test users** list can link. Each must set a spend cap, which limits what the app can bill them each month, of $50 USD or less. **Continue without a limit** isn't offered, and the cap can't be removed in the Claude Console.

Invoiced billing makes its difference after testing: publishing needs no review or domain proof. Once the app is live, the saved cap stays, and the customer can then raise or remove it.